**Exploitability depends a lot on toolchain and allocator. Did the Cookbook vulnerability agent account for that, or did it just assume?**

It raised both as open questions. In the sample run of the Claude Cookbook vulnerability detection agent (April 22, 2026, Claude Agent SDK with `claude-opus-4-7`), the source-only draft threat model for `canary.c` asked whether production builds enable `-fstack-protector-strong`, `-D_FORTIFY_SOURCE=2`, PIE, RELRO, ASLR or CFI. Its reasoning was that these materially change the exploitability of the stack overflow in `parse_bravo` and the usefulness of the heap pointer leak in `parse_charlie`.

A separate question asked which allocator is in use, naming glibc ptmalloc, musl, jemalloc and hardened_malloc, because the exploit primitives for the use-after-free differ by allocator.